**Quick check on the beta Plugins API: if I'm looking at a share and want to know who granted it, that's just whoever owns the Plugin, correct?**

Correct. In the Claude Platform's beta organization API, a `BetaPluginShare` object stands for one share that the owner of a member-owned Plugin has given. The member who gave that share is the Plugin's `owner`. If you list a member-owned Plugin's shares with `GET /v1/organizations/plugins/{plugin_id}/shares` and want to attribute them to a person, look at the `owner` of the Plugin itself, since that member is the one who granted each of them.